**Decision guide: will a file check see this upload?**

File checks (Inference hooks, in beta for Claude Enterprise) let an organization's AI security server allow or deny some uploads on claude.ai. Coverage extends to Claude Desktop and the mobile apps. Several cases look alike but fall on different sides.

| Situation | Covered by a file check? |
|---|---|
| Member attaches a file in a chat, including in the unified Claude experience | Yes, unless it is plain text or code that the app reads itself |
| Member attaches a file in a project | Yes, with the same exception |
| Upload in the new version of projects | Not checked, or not always |
| Member attaches a connector file that is stored as a file, such as an image | Yes |
| Claude fetches or sends a file through a connector | Not checked, or not always |
| Text syncs from a connected source such as Google Drive | Not checked, or not always |
| Member saves a project document | Yes |
| Claude Code or Cowork on the member's computer writes a project document while signed in with the member's account | Yes |
| Other activity in Claude Code or Cowork | Not checked, or not always |
| Claude saves a file such as a spreadsheet to a project from its code-running environment | Yes |
| Claude writes a project document in that environment | No |

Also unchecked, or not always checked, are cloud sessions (including a chat continuing as one), the Files API, Claude Tag, Claude in Chrome, files Claude moves from a linked computer, meeting content, and files arriving from Slack, Microsoft Teams, Discord or email. Any upload type not documented as covered might go unchecked.